The Claude Code Analytics API provides data about Claude Code on a per-user basis: estimated costs and productivity metrics for each user. Its cost figures are estimates. It is an additional route to per-user Claude Code numbers on Claude Platform, next to the cost endpoint of the Usage and Cost Analytics API (beta), which gives per-user cost breakdowns when called with `products[]=claude_code&group_by[]=actor`.